# Interview: preparing a verdict server for Inference hooks file frames

*An illustrative interview with an engineer whose AI security server gives allow or deny verdicts to a Claude Enterprise organization through Inference hooks.*

**Why not simply turn on Check files and see what happens?**

Because it would look fine and protect nothing. File checks (beta) send a file frame, a request describing the upload. The protocol says to allow a frame type you don't recognize, so our old build would normally have answered `allow` to every file. **Failure handling** wouldn't have helped under any setting.

**What order did you follow?**

Rules for file frames came first, with prompt verdicts still working. A trial came next. We turned on **Check files** and confirmed, and any edits to **Largest file size (MB)** or **File verdict timeout (ms)** went in with **Save changes**.

**How did you trial the rules while still blocking bad prompts?**

We stayed in our enforcing **Mode**. The server returned `allow` for each file frame and logged the verdict it would have sent. When the logs looked right, it began returning real verdicts.

**What did that approach cost?**

Failed file frames count toward the circuit breaker in that setup. Had it tripped, prompt checks would have stopped along with file checks.

**Suppose a team builds a server that handles files only.**

It still has to return a verdict for prompts. **Test connection** sends nothing but a test prompt. After a trip, the recovery checks also send only a prompt, and when the server gives no answer, the breaker stays tripped until an Owner turns **Enforce verdicts** back on.